**`permissions.denyInsteadOfPrompting` in Claude Code**

`permissions.denyInsteadOfPrompting` is a Boolean Claude Code setting that keeps a session running when nobody is there to answer a permission prompt. With the value `true`, Claude Code denies a tool call that would otherwise wait on a prompt, and the turn continues. The key requires Claude Code v2.1.319 or later. It is unset by default, so a call that needs approval prompts you.

```json
{
  "permissions": {
    "denyInsteadOfPrompting": true
  }
}
```